The Railway connector, found in the Claude marketplace, allows Claude to take actions in a user's Railway workspaces as well as read from them. Claude can create new projects and redeploy services. It can deploy services from the GitHub repositories that the user has connected, and it can manage feature flags. Tools such as create-project, create-deployment, and redeploy appear in the connector's tool list.